**`fx_vol_surface` in `/analyze-fx-carry`**

`fx_vol_surface` is the LSEG tool behind the volatility step of `/analyze-fx-carry`, a command in the LSEG Financial Analytics Plugin. The command tells Claude to call it for the currency pair under analysis and to extract three figures from the volatility surface: the ATM (at-the-money) vol at the target tenor, the 25-delta risk reversal and the 25-delta butterfly. Together they form the assessment of the carry trade's volatility risk.